Screenwriters using a story-development tool argue with Claude Fable 5.2 over plot points for hours. To keep sessions manageable, the developer hand-rolled a prompt that says "recap everything so far" and pastes the answer back in. The company is now deciding which cloud to run on.

On-demand compaction, a Messages API beta, replaces the hand-rolled recap. The tool sends the conversation with the same system prompt and tools, the `compact-2026-09-04` beta header and `"compaction": {"type": "summarize"}`. It then places the returned `compaction` block, unchanged, first in `messages` and removes the messages it summarizes.

Claude Fable 5.2, Claude Fable 5.1 and Claude Fable 5 can use this beta on Claude Models on Google Cloud in both forms, Anthropic managed and Google managed, and on Microsoft Foundry (hosted on Anthropic). None of the three is listed on Microsoft Foundry (hosted on Azure).